**Different rules for different endpoints**

Hana's publishing backend shares one client configured to continue cut-off replies up to three times. Her chapter generator needs more room than that, while her headline endpoint should never continue at all. She was about to build three separate clients.

One client is enough. The Anthropic TypeScript SDK's beta `betaAutoResumeMiddleware`, which resumes turns that stop early, can be adjusted per call.

To change the limits for the chapter call, she passes another instance in the `middleware` request option. The last instance wins, so it overrides the one on the client. The request options for that call look like this:

```ts
{ middleware: [betaAutoResumeMiddleware({ maxResumes: 6 })] }
```

To turn auto-resume off for the headline call, she passes `resumption: { type: 'disabled' }` on that call. Every other call keeps the limits configured on the client.